# How to place `cache_control` for each kind of tool entry in the Claude API

A `cache_control` marker sets a prompt-caching breakpoint, the point up to which the Claude API caches the request prefix. The right location depends on what the entry in `tools` is.

**Individually defined tools.** Add `"cache_control": {"type": "ephemeral"}` as a field of the last tool in the array, beside `name`, `description` and `input_schema`. All definitions from the first tool through the marked one are cached together.

**An MCP toolset.** An `mcp_toolset` entry expands into several tools, and their order is outside your control. You therefore can't pick the last one yourself. Put `cache_control` on the `mcp_toolset` entry, and the API applies the breakpoint to whichever expanded tool comes last.

**The computer use or browser use toolset.** Mark the toolset entry here too. The breakpoint falls after the toolset's definition. Don't put the marker in a member's `configs` entry, where it isn't accepted, since the members of the toolset load as a single definition.

**Blocks in a batch action.** With these two toolsets, a turn that is a batch action has member `tool_use` and `tool_result` blocks. Any of those blocks can carry `cache_control`, but the marker takes effect at the end of the batch no matter which block holds it. Two or three markers in the same batch behave as one breakpoint.

Before sending the request, count the markers. A request is limited to four breakpoints, and every marker in a batch counts toward that limit even when it duplicates another. Use no more than one in any turn.